**Tool runner: code that can be deleted from a manual loop**

The tool runner, a beta-namespace helper in the Claude SDKs, replaces a hand-written `while response.stop_reason == "tool_use"` loop. Three kinds of application code disappear with the switch. The `try/except` that wraps tool errors goes away because the SDK does the error wrapping. Code that builds `tool_result` blocks, the blocks that carry a tool's output back to Claude, goes away because the SDK formats results. Appends to a running `messages` list go away because the SDK manages the conversation. All three are handled internally.